**Q: My scheduled check on ZDR customers found one profile at `rejected` and another that slid from `active` back to `pending`. Same handling for both?**

They share one step, but `rejected` needs more. These values come from `programs.efs.status`, which reports zero data retention (ZDR) status because ZDR and Enterprise Frontier Safeguards (EFS) use one mark.

- **`rejected`:** Stop ZDR, remove the customer's mark, and from then on treat them as a customer without EFS, whose requests carry an unmarked user profile's ID through the workspace without EFS.
- **`pending` after previously being `active`:** Stop ZDR.

In both cases, your platform stops ZDR by moving that customer's requests for models under your ZDR terms to 30-day retention.